SK Telecom's Telco fine-tuned model produced a smaller share of poor answers than the base model did. Anthropic's case study on SK Telecom (SKT), which covers the company's use of Claude in Amazon Bedrock for customer service, reports that the proportion of low-quality responses in the Telco fine-tuned model decreased by 68% compared to the base model.